Ending Anthropic's use of a draining Amazon S3 bucket, one no workspace uses anymore, can take several actions in Enterprise Frontier Safeguards (EFS, in beta) on Claude Platform. Through the Admin API, a single delete call isn't enough. In the Claude Console, the bucket's row under **Storage destinations** on the Data retention page may linger after you choose **Delete** from its menu. A row still listed after an hour calls for the Anthropic account team. For one still listed after a few minutes, the menu item to select is **Finish deleting**.